**Same document, new question each time**

A research assistant app may send one paper to Claude many times while only the question changes. Caching the paper improves performance on those repeat queries. To do it, mark the `document` block, outside its `source` object, and place the question in a text block afterward. The marker is `"cache_control": {"type": "ephemeral"}`, which applies prompt caching. This Python SDK example expects the base64 string in `pdf_data`:

```python
import anthropic

client = anthropic.Anthropic()
message = client.messages.create(
    model="claude-opus-5-6",
    max_tokens=1024,
    messages=[
        {
            "role": "user",
            "content": [
                {
                    "type": "document",
                    "source": {
                        "type": "base64",
                        "media_type": "application/pdf",
                        "data": pdf_data,
                    },
                    "cache_control": {"type": "ephemeral"},
                },
                {"type": "text", "text": "Which methods does the paper compare?"},
            ],
        }
    ],
)
```